The Claude Batch API suits work where nobody is waiting on the response and a tool loop's inputs can be gathered in advance. It does not suit synchronous chat, which cannot absorb the 24-hour window, or tasks where each fetch depends on the previous result. Flattening a loop into one request can also change how the model reasons. In the August 2026 Claude Cookbook cost-optimization guide, batched Sonnet at medium effort ran at roughly half the interactive cost but scored 9/10 rather than 10/10.